# Briefing: planning for trouble in Zoom iOS Meeting SDK apps

**Subject.** Anthropic's knowledge-work-plugins GitHub repository includes a partner-built Zoom plugin, a Claude plugin that helps developers choose a Zoom surface, shape an implementation and debug failures. Within its Meeting SDK skill, the iOS high-level scenarios file sketches three apps. They are a telehealth client app, an internal host app, and a branded custom in-meeting experience. Two of these sketches include a measure aimed at things going wrong, and this briefing covers those two.

**Telehealth client app: leave a trail for support.** The user of this app joins the meeting as an attendee and meets strict permission prompts. To guide that user, the app relies on waiting-room callbacks and status callbacks. Its provision for trouble is a record of diagnostic events kept at the app level, whose stated purpose is support triage, the sorting of reported problems.

**Branded custom in-meeting experience: keep a way back.** This app begins at a default UI parity baseline, which means that it first matches the default interface. Custom UI modules are then added for selected controls and views. Its provision for trouble is a fallback path, maintained for the case in which advanced features regress, or stop working as they did, after an SDK update.

**How the two differ.** The telehealth scenario collects information that helps support staff sort out an issue. The branded scenario preserves an alternative route for one named trigger, an SDK update that causes advanced features to regress.